# Worked example: a `431` from the Claude apps gateway

A platform engineer signs in to the company's Claude apps gateway from Claude Code, and her requests then fail with `431`. She belongs to a large number of groups in the identity provider (IdP).

The administrator searches the gateway's log and audit events and finds nothing. That absence is normal: the gateway records neither a log line nor an audit event when it rejects a request for oversized headers.

He compares the thresholds next. The gateway returns `431` once a request's headers total more than 256 KiB, or more than `limits.max_request_header_bytes` when that key is set. Versions before v2.1.284 cut off at 16 KiB.

He starts with the first remedy that applies:

1. **Is the gateway older than v2.1.284?** It is, so he upgrades.
2. **Is `limits.max_request_header_bytes` set?** It isn't. If it were, the remedy would be to raise the value or delete the key.
3. **Does `431` persist, or did neither step apply?** The errors continue, so he has the IdP emit fewer groups.

Before trimming the groups claim, he lists every group that a setting depends on, and keeps them all:

| Setting | What the group decides |
| - | - |
| `oidc.allowed_groups` | Who can sign in |
| `admin.admin_groups` | Who can call the admin API with their gateway session |
| `match.groups` in `managed.policies` | Which policy a developer gets |
| `groups` on an upstream | Which upstreams serve a developer |
| `rbac_group` spend caps | Which group caps apply |
| `attributionProject` in Claude Code settings | The group that spend is logged under |